A grant writer named Tomasz keeps years of past proposals, budgets and reports in Google Drive. Whenever a funder emails a question, he hunts through folders, opens an old file and pastes paragraphs into Claude so it can help him answer. He already uses the Gmail connector for the emails themselves.

For the files, the fit is the Google Drive connector in the Claude apps. A connector links Claude to an outside service, and this one lets Claude search your Drive files and read them. That covers the two steps Tomasz does by hand, finding the right document and bringing its text into the chat.

Gmail and Google Drive are different connectors, so Tomasz adds Google Drive alongside Gmail. The Gmail connector keeps handling his messages, and the Google Drive connector handles what is stored in his Drive.